The scoring system of the Code Review Plugin, in Anthropic's claude-plugins-official repository, rates every issue found in a pull request independently on a scale of 0-100. The score takes into account evidence strength and verification. A threshold, 80 by default, then filters out low-confidence issues. When an issue concerns CLAUDE.md, the repository's guideline file, scoring verifies that the guideline explicitly mentions it.